An agency that builds e-commerce storefronts is picking a Claude model for its coding agent. The owner's spreadsheet ranks candidates by price per token, and she wants a baseline figure for Claude Fable 5.1.

On Claude Platform, models are better compared on cost per completed task than per token. Anthropic has such a figure from its subset of SWE-bench Pro, a benchmark of long-horizon software engineering tasks. In one run at its default effort on August 26, 2026, counted over 478 problems, Claude Fable 5.1 solved 92.3% for $1.19 USD per solved task. The cost is priced as a customer's organization is metered.

She can add two columns, solve rate and cost per solved task, and enter that result with its conditions: one run, default effort, 478 problems. The score isn't comparable to the public leaderboard, and a trial on storefront tickets should confirm it.